Developers who want Claude's help with Zoom integration work can find a plugin organized around `SKILL.md`-based workflows and accompanying reference material. It lives on GitHub in anthropics/knowledge-work-plugins, inside the `partner-built` folder at the path `partner-built/zoom-plugin`. This Zoom developer plugin is named the Zoom Plugin.